**Q: I ran `/login` in Claude Code, so I'm signed in, yet none of my claude.ai plugins appear in the terminal. My shell profile does export an auth token. Could that matter?**

Yes. Syncing plugins from claude.ai into a Claude Code terminal session depends on your claude.ai account sign-in. Having run `/login` isn't sufficient if something else supplies the session's credential in place of that sign-in. claude.ai plugins neither sync nor load when the credential comes from any of these:

- the `ANTHROPIC_AUTH_TOKEN` environment variable
- the `CLAUDE_CODE_OAUTH_TOKEN` environment variable
- an `apiKeyHelper` script

Check which one is active in your environment and start a session that uses the claude.ai sign-in instead. Terminal sync also needs Claude Code v2.1.273 or later.